For an agent that should handle hundreds of documents by running many agents in phases, with or without a roster of agents alongside, Claude Managed Agents needs a short piece of configuration. The outer object carries the type `multiagent_20261001`, and an inner `workflows` object carries the type `enabled`. Assembled, this is the dynamic workflows setting: `multiagent: {type: "multiagent_20261001", workflows: {type: "enabled"}}`. Using it together with a roster is supported.